**`_state.json` and its neighbours as inputs to a results page**

`_state.json` supplies the split and the best variant to a custom hillclimb results page in the `claude-api` skill's tooling. The other files that figures are computed from are `results.jsonl`, `errors.jsonl` and `vN/change.*`. Order matters: the report builder, which produces `report.html`, is run first and the custom page is generated afterward. Typing a number into the page by hand is never allowed.